**Where should a client-credentials exchange happen?**

*We plan to vault our OAuth client secret as an environment-variable credential and let the Claude Managed Agents sandbox request its own access token. Any problem with that?*

Yes: the token ends up readable in the sandbox. Secret substitution is outbound only. The placeholder is replaced with the real client secret as the request leaves, but responses come back as sent. A client that trades the vaulted secret for a session token, as in an OAuth client-credentials grant, receives that token unredacted, where code running in the sandbox can read it.

Perform the exchange yourself, outside the sandbox, and store the resulting token in the vault in place of the client secret. The agent then sees only a placeholder, and the token is substituted on requests to the credential's allowed hosts.